**Q: Which MCP proposals are on the Extensions Track? I only know about MCP Apps.**

MCP Apps is one of five. Among the Model Context Protocol's Specification Enhancement Proposals (SEPs, its mechanism for proposing major changes), these have the type Extensions Track:

| SEP | Title | Created |
| - | - | - |
| SEP-1865 | MCP Apps - Interactive User Interfaces for MCP | 2025-11-21 |
| SEP-2127 | MCP Server Cards - HTTP Server Discovery | 2026-01-21 |
| SEP-2640 | Skills Extension | 2026-04-23 |
| SEP-2663 | Tasks Extension | 2026-04-27 |
| SEP-3415 | Events Extension | 2026-10-05 |

All five have status Final, meaning each was finalized with a complete reference implementation. MCP Apps has the earliest creation date of the group, and the Events Extension has the latest.